Get User is an endpoint of the Claude API that retrieves one member of an organization. It is called with an HTTP GET request to `/v1/organizations/users/{user_id}`, where the final path segment is the user ID of the person being looked up. Each call is about a single member, the one whose ID appears in the path.

```
GET /v1/organizations/users/{user_id}
```